The incident thread dated 2026-05-07 in which Priya Shah traces CI failures to a runner image update that broke an env var never happened. It is sample data, written to look like a conversation in an incident channel, and it serves as a test fixture in Anthropic's oncall-kit GitHub repository. Its title carries the label "FICTIONAL — test fixture", so neither the person nor the outage should be cited as real. This made-up thread is INC-2002, stored at `test-fixtures/corpus/threads/INC-2002.md`.